**Staying responsive while a build runs**

With async tools on the Claude Messages API, Claude can answer the user's next message while a slow tool such as a build is still running. That depends on your code, because the waiting happens in the application and no request is open meanwhile. If the loop blocks until the build finishes, a new message sits unanswered. Treat the arrival of a user message as a reason to stop waiting. Apply this when the loop is idle after Claude's turn has ended, and also when it is holding a call to the `wait` tool.